**I need to bulk-create a few hundred Zoom meetings through the API. Is there a daily cap I should plan around?**

There is a per-user cap. Zoom limits meeting and webinar create/update operations to 100 per day per user, and the count resets at 00:00 UTC. That figure comes from the Zoom plugin's `build-zoom-rest-api-app` skill in the anthropics/knowledge-work-plugins repository. Updates are covered by the limit as well as creations, and it applies to webinars along with meetings.

A few hundred meetings under a single host would exceed the limit within one day. For bulk work, the skill recommends distributing the operations across different host users.